**Could Claude launch the same expensive job twice?**

*Our tool starts a paid job on another system. If I deliver the outcome as a late result, am I guaranteed Claude uses it?*

There's no guarantee. With async tools on the Claude Messages API, you answer a call with `status: "running"` and send the outcome later in another `tool_result` block. In rare cases, Claude calls the same tool again and doesn't use that late result. Since your tool costs money, make a repeat call safe, and do the same for any tool that changes something. When a duplicate call arrives, don't start the work again. You can return the job that is already running or, if it has finished, its stored result.